A request to sketch resistors in series and in parallel, to show a battery with a switch and an LED, or to draw a circuit built on an Arduino, ESP32 or Raspberry Pi falls under one component of a Claude plugin. Any wish for a wiring diagram, schematic or circuit diagram matches its stated use. That component is circuit-diagram-maker, included in the Circuit Diagram Maker plugin, whose drawings receive no testing or safety check according to its marketplace listing.